**Reading the earlier-copy sentence in `Could not move the new copy of this plugin version into <path>`**

`Could not move the new copy of this plugin version into <path>`, a Claude Code plugin install error, also states what happened to the previously installed copy:

* `The previously installed copy was moved back`: the version you had remains installed.
* `had to be removed first`, `was not moved back`, or `could not be moved back`: that plugin version stays uninstalled until an install succeeds.
* No sentence of this kind: no earlier copy existed, so the version isn't installed yet.